**Adding a missing wait tool, on and off a thread**

Without a message thread, adding the wait tool to a Claude Messages API conversation means putting its entry in `tools`. A thread makes this harder, because `tools` isn't accepted in a continue request; the conversation must be replayed in a new create request that includes the declaration. In both setups, a custom tool called `wait` is no substitute and gets renamed first, together with its past calls in `messages`. These steps clear the error `a request with a running or late result needs an entry for the wait tool`.